# Before and after: a database migration agent with and without async tools

An agent on `claude-sonnet-5-6` has three custom tools on the Claude Messages API: `backup_database` (slow), `read_schema` (fast) and `apply_migration` (risky). The migration must not run until the backup has succeeded. Suppose one response calls `backup_database` and `read_schema` together.

**Without async tools,** Claude receives neither result until the backup returns.

**With async tools,** available on Claude Opus 4.8 and newer models, the application replies immediately. One message carries both results: the schema as an ordinary result, and a `tool_result` with `"status": "running"` as the backup's first result. That first result is what makes the backup call async. Its `content` should be short, say that the work is still running and give the job ID. The request must also declare the wait tool, `wait_20261101`, in `tools`.

The backup call then has three possible states:

| `status` | State of the backup call | Safe to migrate? |
| --- | --- | --- |
| `running` | Open, and accepts more results | No |
| `completed` | Ended | Only if the application has confirmed a good backup |
| `failed` | Ended with an error | No |

The risk lies in the first row. Claude continues to work during the backup, so it can call `apply_migration` before the check has passed. The application must not count on Claude interpreting a tool result correctly. It enforces the order in its own code, here in Python:

```python
def apply_migration(job_id, verified_backups):
    if job_id not in verified_backups:
        raise RuntimeError("Backup has not been verified yet.")
    run_migration()
```

Only the application's backup code adds IDs to `verified_backups`. Deploys, payments and any other step that needs an approval or a check first call for the same kind of gate.